**Our app lets users change Claude models mid-chat. I planned to strip the thinking blocks and store one transcript per model. Sound reasonable?**

Skip both steps. To switch models in a Claude API conversation, change the model ID and continue sending the whole conversation. Leave the thinking blocks in, and keep one history, not a separate one for each model.

Preserved thinking, the feature that determines which earlier thinking blocks a model such as Claude Opus 5.5 or Claude Fable 5.1 can use, handles the rest. If the new model can't use a block, the API drops it for that request with no error and no charge. Stripping blocks yourself is the way a switch loses reasoning permanently.